A new office assistant at a heating company wants to see which bills pass quietly and which go to the boss. The coding rules of the ap-processor skill, in Anthropic's small-business plugin, include two made-up examples. Ferguson invoice 88231, for USD 3,417.02, raises no question because vendor history and printed line references agreed. A condenser and line set (USD 2,980) marked "Maple St" go to Materials on that job, shop consumables (USD 196) go to Shop Supplies as overhead, and freight (USD 241.02) goes to Maple St with the materials it carried. The contrast is a first bill from a new sheet-metal fabricator, USD 8,900, reading only "fabrication per quote." It goes to the owner, Ray, with a proposed code of Subcontractor and a note that the vendor has no history and the amount is large enough to matter.